Claude Console organizations on Claude Platform define five organization-level roles, each with its own permissions:

| Role | What it permits |
| --- | --- |
| `user` | Use playground |
| `claude_code_user` | Use playground and Claude Code |
| `developer` | Use playground and manage API keys |
| `billing` | Use playground and manage billing details |
| `admin` | Everything above, plus manage users |

This list does not apply to Claude Enterprise organizations, whose different role set includes owners and a primary owner.